A dog walker texts tasks to her assistant between appointments. She would like a quick reaction on each message to show it was received, with answers threaded under the question they belong to.

The iMessage channel plugin for Claude Code cannot do either. It sends through AppleScript to Messages.app, and AppleScript can send messages but cannot tapback (react to a message), edit, or thread-reply. Those three actions require private API.

The channel's delivery configuration is limited accordingly, and there is no `ackReaction` or `replyToMode` setting on it. What she can adjust is how long replies are split, through `textChunkLimit` and `chunkMode`, both set with `/imessage:access set <key> <value>`:

```
/imessage:access set textChunkLimit 5000
```